# Worked example: reading an environment variable credential

An engineer uses the `anthropic_beta_vault_credentials` data source of the Anthropic Terraform provider (public beta) to inspect a vault. One credential in the `items` list has values under `auth.environment_variable`, whose three attributes are `secret_name`, `injection_location` and `networking`. Suppose they read as follows:

| Attribute | Example value |
|---|---|
| `secret_name` | `EXAMPLE_TOKEN` |
| `injection_location.header` | `true` |
| `injection_location.body` | `false` |
| `networking.limited.allowed_hosts` | `["*.example.com"]` |

**Which variable is it?** The `secret_name` attribute is the name of the environment variable, here `EXAMPLE_TOKEN`.

**Where in a request does the secret go?** The `injection_location` attribute says where in the outbound request the secret value is substituted, using two Booleans. Because `header` is true, the placeholder is substituted in request header values. Because `body` is false, it is not substituted in the request body.

**On which hosts?** The `networking` attribute covers the outbound hosts on which the secret value is substituted. It nests `limited` and `unrestricted`. The second has no attributes of its own, whereas `limited` has `allowed_hosts`, a List of String giving the destination hosts of the requests that receive the secret.

An entry in `allowed_hosts` matches the request host exactly, and a wildcard entry covers subdomains only. With `*.example.com` as the sole entry, a request to `api.example.com` matches because it is a subdomain of `example.com`. A request to `example.com` itself does not match.